A tile importer's stock assistant returns errors on every call. A connect token for its Claude Enterprise MCP tunnel had leaked, and when the Owner compares the engineer's list of certificate authorities (CAs) with **Certificates** on the tunnel's page, the company's own CA shows up as revoked.

The comparison has two cases, and only the first one that applies is followed. An unknown certificate or token, one that no cluster or host uses and no Owner recognizes, comes first and leads to the compromised MCP tunnel response. The importer finds nothing unknown, so the second case governs.

Calls keep failing until the CA is replaced. Because the leak involved a connect token, the Owner first has new connect tokens deployed. After that, the Owner asks the engineer to follow the "If the CA was revoked" procedure. With a leaked setup token, that procedure would begin directly.